A small team behind a veterinary scheduling product runs its link to Claude on a single Linux host with Docker Compose. A developer is asked which release is deployed, and finds that the usual advice, running `helm list -n mcp-tunnel`, applies only to installs made with `helm`.

For an MCP tunnel in Claude Enterprise deployed on Docker Compose, the answer is in the `.env` file of the deployment directory. That file holds the image digests, the `sha256:` values that identify the images. The developer opens `.env` and matches those digests against the ones that Anthropic publishes for each release.

Release 3.0.0, for instance, lists this digest for the tunnel client image `tunnel-client` `v0.4.9`:

```text
sha256:c2c8d7e0b49f5cd892d76e9912d87a7c543d929425637d7d2fa7a57d1444f94b
```

The proxy image `tunnel-gateway` has its own published digest to compare in the same way.